# Decision Guide: Does This Belong in the Client Communication Log?

Students using Claude for Law School Clinics, the `legal-clinic` plugin in Anthropic's `anthropics/claude-for-legal` repository, keep a communication log for each case. It is a running `log.md` in that case's folder under `client-comms/`. The folder's README describes the log as a "factual record of contact, not legal work product." The questions below sort material on that basis.

**Was it a contact with the client?** Log it. The file covers every incoming and outgoing contact by phone, email, text, letter or in-person meeting.

**Is it what happened during the contact?** Put it in the entry's summary, which is two to four sentences of substance, with tone included where it matters.

**Does someone now owe something?** List it under action items. An item the student owes the client gets a deadline, and an item the client owes the student gets its expected timing. Add a follow-up due date if one applies.

**Is it an observation that matters but fits no other field?** Use the notes field. The template's examples are the language used, a family dynamic observed and the client's anxiety level.

**Is it substantive analysis of the case?** Leave it out. Analysis lives in the intake, memo and status files.

**Is it a draft of a document?** Drafts are kept in separate case folders, not in `client-comms/`.

**Is it a privileged, attorney-only note?** Such notes stay in whatever the clinic uses for internal case notes.

For anything these questions miss, the README's general instruction applies: the substance of a contact goes in the log, while strategy and analysis are kept elsewhere.